One row in a shipping port operator's plugin report looks contradictory: a version lists no components at all, but its classification is `privileged`. The analyst who built the report suspects bad data and is about to filter the row out.

The row is plausible. In the Claude Enterprise Plugins API, `components` and `reach` cover different ground. `components` leaves out monitors, LSP servers, workflows, and app settings. `reach`, the one-value summary of how far a version extends on members' machines and beyond, counts everything the version declares, those four included. A plugin holding only a root `.lsp.json` file or a `workflows/` folder can thus show an empty `components` list alongside `privileged`. An empty list can even accompany `remote`, if something else the version declares makes it so.

The report should keep the row and sort on `reach`, not on the number of components.